**Review of a preserved-thinking migration plan**

*Plan under review:* "Replay our captured conversations with `drop_block_probe.py` against Claude Opus 5.5, including the Amazon Bedrock captures. If no thinking blocks drop, close the ticket."

Background for other reviewers: Claude Opus 5.5 has preserved thinking, so a `thinking` block is tied to the system prompt, tools and messages that preceded it, and editing them breaks the binding. The Python probe replays conversations to find those breaks.

**1. The plan has no self-test.** An absence of drops proves little until you know the check is running. The probe's `--self-test` mode sends a deliberately broken conversation and confirms that the API reports it. Put it ahead of every measurement.

**2. The plan has no failure branch.** If the self-test prints `NOT WIRED`, work through the known reasons: an incorrect model id, a platform without the controls, an absent beta header, a typo in the field, or a gateway or proxy discarding `anthropic-beta` or `block_binding`.

**3. The Bedrock captures need another route.** The probe is first-party only. It cannot replay what was captured on Amazon Bedrock, and the same holds for Google Cloud Vertex AI. For that traffic, run the account's own client and read `input_transformations` from what comes back.

**4. Replays are the only evidence listed.** The API's diagnosis is the strongest source, followed by a diff of consecutive request bodies and then the code. Schedule the diff and the code read before the paid replays to direct them, and return to both to map each diagnosed break to its line.